**Our dashboard charts `input_tokens` as "prompt size" for Claude API calls. That's the full prompt, isn't it?**

With prompt caching in use, it isn't. The `input_tokens` field covers only what comes after your last cache breakpoint. Tokens read from the cache and tokens written to it are reported in separate fields, and the complete figure is the sum of all three:

```text
total_input_tokens = cache_read_input_tokens + cache_creation_input_tokens + input_tokens
```

Take a 50-token question asked about a cached document of 200k tokens. The API reports `input_tokens: 50`, while the real input is 200,050 tokens. Whenever you have cached content, expect `input_tokens` to be typically much smaller than the total, and chart the sum if you want prompt size.